The response to `tasks/update` is a bare acknowledgement in the example flow of SEP-2663, the Model Context Protocol (MCP) Tasks Extension proposal created 2026-04-27 (Final, with the current specification as the authority):

```json
{
  "jsonrpc": "2.0",
  "id": 6,
  "result": { "resultType": "complete" }
}
```

It contains no task status. The server processes the submitted `inputResponses` asynchronously and moves the task from `input_required` back to `working`, a change the client observes on a later `tasks/get` poll.